A portfolio manager at a drug developer doubts that a promising earlier result will hold up in a larger trial. He asks which part of a forecast report deals with that doubt, and how deeply.

In reports from Anthropic's Clinical Trial Forecast skill, the style guide makes this question the centre of gravity. The derivation of the forecast trial's effect from the earlier data is to anchor all three parts: the Summary, the narrative and the appendix. The guide tells Claude to lay out three things in full: the evidence, the alternatives considered, and the sensitivity of the estimate to each step. The reason is the guide's rule that space follows what is load-bearing for the forecast's uncertainty. He should find the derivation in the Summary and be able to follow it through the narrative into the appendix.